**For a usage dashboard, I want the server, tool and arguments behind each MCP call Claude makes. Which block has that?**

Filter the response content for `mcp_tool_use`. Claude's MCP connector, the beta Messages API feature for reaching remote MCP servers, reports each call in this form:

```json
{
  "type": "mcp_tool_use",
  "id": "mcptoolu_014Q35RayjACSWkSj4X2yov1",
  "name": "echo",
  "server_name": "example-mcp",
  "input": { "param1": "value1", "param2": "value2" }
}
```

The tool is in `name`, the server in `server_name`, and the arguments in `input`. Store `id` too, since the matching `mcp_tool_result` block repeats it as `tool_use_id`. Look blocks up by `type`, because with the `mcp-client-2026-09-15` or `mcp-client-2026-11-21` header a response can begin with `mcp_tool_listing` blocks.